"Can we promise this in the launch plan for next quarter?" asks the product lead at a fitness-coaching company, pointing at a feature that lets customers create an account and log in using their Claude identity. The engineers want to hard-code the current request parameters and treat the job as finished.

The feature is Signing in with Claude, and it is a Beta Service. That means prerelease software, provided under the company's agreement with Anthropic, such as the Commercial Terms of Service, and under the Service Specific Terms. Endpoints, parameters, and behavior can change while the beta lasts, and the service might not be suitable for production use. The team should read those terms before committing to a date, and should expect that the integration code may need revising if the service changes during the beta.